**Changing the inference provider**

The inference provider of a self-hosted Claude Managed Agents server is the service that receives its model calls. Changing it takes four steps:

1. Add the provider's `inference` settings to the server's settings file.
2. Give the server the provider's credential.
3. Restart your servers.
4. Check the provider.

Step 3 differs on Docker Compose when step 2 changed `.env` or `docker-compose.yml`. A restart doesn't reread those files, so run this instead:

```bash
docker compose up -d
```